**Portable path check for a PreToolUse hook?**

*Claude Code, mixed Windows and macOS team. How do I write one path comparison that works for both?*

Normalize first, then look for a segment. A PreToolUse hook runs before a tool call is processed, and for `Write`, `Edit`, and `Read` it receives `tool_input.file_path` as an absolute path, with backslashes on Windows. Turn those into forward slashes. In a Bash script file:

```bash
FILE_PATH="${FILE_PATH//\\//}"
```

In Python:

```python
file_path = file_path.replace("\\", "/")
```

After that, match a path segment such as `/src/`. Don't anchor the pattern with `^`, because the path is absolute and doesn't begin at your project folder. Skipping the normalization means a forward-slash check never matches on Windows, and the call proceeds unblocked.